Once an MCP connector has been submitted to the Claude directory, its author will want to know where the review stands and what Anthropic's reviewers have said about the server. Both pieces of information, the review status and the reviewer feedback, can be followed after submission. The author tracks them by managing the connector's directory listing.